**The Ctrl+R history picker**

Ctrl+R opens the history picker in Claude Code for searching earlier prompts. Claude Code 2.1.129 (May 6, 2026) set its default scope to all prompts across all projects, which matched how it behaved before version 2.1.124. Pressing Ctrl+S narrows the search to the current project or the current session.